**Comparison: Copyright and Patent Licenses in the claude-code-playground CLA v2.2**

Contributors who sign the Individual Contributor License Agreement (CLA) v2.2 for the claude-code-playground project grant two licenses. Both go to Anthropic, PBC and to recipients of software that Anthropic, PBC distributes. In the table, the "Work" is the agreement's term for products that the company owns or manages.

| | Copyright license (section 2) | Patent license (section 3) |
| --- | --- | --- |
| Shared terms | Perpetual, worldwide, non-exclusive, no-charge, royalty-free | Perpetual, worldwide, non-exclusive, no-charge, royalty-free |
| Revocability | Irrevocable | Irrevocable except as section 3 states |
| Permitted acts | Reproduce, prepare derivative works of, publicly display, publicly perform, sublicense, distribute | Make, have made, use, offer to sell, sell, import, otherwise transfer |
| Object | The contributions and their derivative works | The Work |

The patent license carries a limit on scope. It reaches only patent claims that the contributor can license and that are necessarily infringed by the contribution alone, or by the contribution combined with the Work to which it was submitted.

It also carries a termination clause. Suppose an entity institutes patent litigation against the contributor or any other entity, and a cross-claim or counterclaim in a lawsuit counts as such litigation. If the suit alleges that the contribution or the Work constitutes direct or contributory patent infringement, any patent licenses granted to that entity under the agreement for that contribution or Work terminate as of the date of filing.

Beyond what is licensed to Anthropic, PBC and its software recipients, all right, title, and interest in the contributions stays reserved to the contributor.